A volunteer who runs a gardening discussion board has a rambling page of house rules, and his helpers disagree about what to do when someone breaks them. He wants a model for laying the rules out so that each one states its consequence.

The content moderation recipe in Anthropic's claude-cookbooks repository includes one such layout: a sample community content policy for Northwind Media, an example company. It is written as numbered clauses under four headings: Conduct, Privacy, Spam and promotion, and Reviews. Every clause calls for one of two actions, either removing the content or flagging it for review. Two clauses show the pattern:

```
3.1 Primarily promotional content is removed.

4.1 A product review showing signs of an undisclosed paid or incentivized origin is flagged for review.
```

The volunteer can find all six clauses, from 1.1 to 4.1, in `capabilities/content_moderation/data/ugc/policies.md`.